**How do I get an independent review of code that Claude Code just wrote, from something that wasn't part of writing it?**

Open a second Claude Code session and use it as the reviewer. Say the first session writes a rate limiter. A second session in the same checkout then reviews the file, without having watched it being written:

```text
Review @src/middleware/rateLimiter.ts
```

The shared checkout is deliberate here. Separate pieces of work should each get their own checkout, but the reviewer is looking at the same code the first session produced.

To get the results back to the author, either paste the reviewer's findings into the first session or ask the reviewer to send them.